**Defining sales context once for Claude**

Suppose a sales team wants Claude linked to its CRM and knowledge base, familiar with how the team sells, and equipped with commands that range from researching prospects to following up after calls. That setup could be specified a single time, with Claude then drawing on it any time it applies. Anthropic offers this scenario as an example of a sales plugin in Cowork, where a plugin is a package that combines skills, connectors, slash commands, and sub-agents.